Describing the next step and then ending the turn leaves that step undone until the user replies. Two system prompt additions for Claude Fable 5.1 attack this gap. "Delivering work" states that a step the model has decided on is "something to run, not to announce". The autonomy block adds a final check: a closing plan, list of next steps, or promise such as "I'll…" or "let me know when…" must be executed with tool calls. It rejects session or context length as grounds to stop, allowing only completion or a block on user-only input.